Anthropic's case study of Solve Intelligence, a company that builds patent AI with Claude, describes how patent applications were written before AI tools. The document was written by hand. An attorney read disclosure materials, interviewed the inventors to pin down what made the technology novel, and scoped the claims to capture it. One missed detail could weaken a client's patent.